**Why am I receiving `agent.thinking` events with nothing in them where the agent's status notes used to be?**

On some models, Claude Opus 5.5 among them, longer text that a Claude Managed Agents (beta) agent writes between tool calls might not be delivered to your client. In place of an `agent.message` event, the stream carries an `agent.thinking` event, and that event type has no text.

If those notes feed a progress display for your users, change the prompt so that the agent keeps each update to one short sentence. For example, the system prompt could say, "Between tool calls, describe your progress in a single short sentence." Check this behavior before you move an agent to a new model, since it differs by model.